# Briefing: What the Read Carries and What Documents Show

**Subject.** The file `partials/rules/account-only-systems.md` in Claude for Financial Advisors, Anthropic's reference-implementation plugin for Claude Cowork. It governs systems whose records are accounts and the people or entities that own them, such as a custodian, where no household object exists to look up.

**Scope of the read.** The read is the request for the system's data, and the dispatch is what instructs it. The read covers exactly the accounts the advisor confirmed. Its dispatch makes two statements: that the advisor confirmed these accounts, and that a title differing from the household's names is not a mismatch.

**Changes that are ruled out.** Claude is told never to add an account because its owner's name matches and never to drop one because its title looks different. It is also told never to widen a single account the advisor named to its household, and never to narrow a household to one account.

**Accounts outside the set.** These appear in neither the household's figures nor its documents. A note saying that the account was left out must not name it either, because it may belong to another client.

**Account numbers.** The treatment depends on the destination:

| Destination | What identifies the account |
| :---- | :---- |
| Anything shown to the advisor | Masked number, never the full one |
| Anything written into a document | Masked number, never the full one |
| The dispatch, where the system gives its own key | That key |
| The dispatch, where it gives none | The full account number |

The dispatch carries an identifier because a read needs a way to look each account up.